Weighing a currency carry opportunity in the LSEG plugin for Claude involves three kinds of analysis. Spot and forward curves are used to evaluate the carry, ratios of carry to volatility (carry-to-vol) are mapped across tenors, and vol skew is assessed for risk signals. The plugin's marketplace listing puts these together as FX Carry Trade, one of its two FX & Macro workflows.